A QA tester on an accounting-software team wants a practice area for trying QuickBooks API calls, and she expects to start over more than once. Such a test environment is called a sandbox, and sandbox setup is one step in the onboarding flow of the Intuit Developer plugin, which is listed in the Claude marketplace. Four of the plugin's tools concern sandboxes:

```
Intuit_developer_sandbox_create
Intuit_developer_sandbox_delete
Intuit_developer_sandbox_list
Intuit_developer_sandbox_reset
```

Their names give the actions: create, delete, list and reset. For starting over, `Intuit_developer_sandbox_reset` is the name that corresponds to her need, while `Intuit_developer_sandbox_list` corresponds to seeing which sandboxes exist. Working in a sandbox suits the plugin's stated purpose, since Intuit Developer is designed for developer onboarding and API setup, not for managing production accounting data.